**Q: My reading is that Claude Code's 30-day retention in the HIPAA example isn't a hard guarantee, and some local data could hang around longer. Am I right?**

You are. The example `settings-hipaa.json` in anthropics/claude-code sets a 30-day retention period for local session data, adjustable through `cleanupPeriodDays`, but its README warns that data can outlive that period for two reasons. Cleanup runs only when Claude Code runs, so a computer where Claude Code isn't run doesn't clean up. Cleanup also never deletes auto memory. The README points to "Check the retention sweep" for confirming that each computer runs the cleanup, and to "Manage local session data" for what to delete when a developer leaves.